**Q: Custom board columns in Canopy: how are add, rename and delete tested?**

Scenario 7 of prompts/canopy/BUILD_PLAN.md, the Canopy project management app spec in the archived anthropics/riv2025-long-horizon-coding-agent-demo repository, exercises all three. Adding happens under Project Settings > Workflow, where the tester inserts "QA Testing" between In Review and Done and gives it a WIP (work-in-progress) limit of 3. Back on the Board, the new column must appear, and dragging an issue into it must update the issue's status. Renaming is inline: clicking the column header lets the tester change the name to "QA". For deletion, the column's issues are moved to Done first, and the tester then verifies that the column is gone from the board.